Letting employees of every role link internal tools and systems, work through complex data, produce SQL queries with no technical background and automate their workflows was what Block set up its internal AI agent to do. That agent is codename goose, which Block makes as open source software, and its default model inside the company is Claude on the Databricks Data Intelligence Platform. Anthropic's customer case study describes the arrangement at Block, which is the company behind Square, Cash App and Afterpay, among other financial services.